An electric car charging network keeps a spreadsheet of which teams create which kind of agent session, so that its shared tool service knows whether to wait for a pause before answering. The spreadsheet is always out of date.

Claude Managed Agents (beta) puts that answer on the session response. The `async_tools` field (Java, PHP: `asyncTools`; C#, Go: `AsyncTools`) shows whether the session uses async tools, which let the agent keep working while its calls run. In the Python SDK, with `session` holding a session response:

```python
print(session.id, session.async_tools.type)  # sesn_01... enabled
```

Code that handles a session it didn't create checks this field to select how it answers calls. When the type is `enabled`, it keeps an event stream open, acts on each call's own event, and doesn't wait for `session.status_idle`. The setting can't change after creation.